While a GitHub Actions job is applying Claude API resource files with the `ant` CLI's `ant apply`, other commits can land on `main`, and a plain push of the lockfile `claude-lock.json` would then be rejected. Rebasing first, with `git pull --rebase`, solves that. The commands below form the job's lockfile step, which carries `if: always()` since a partial apply still records what it created.

```bash
git diff --quiet claude-lock.json && exit 0 # nothing changed
git config user.name "github-actions[bot]"
git config user.email "github-actions[bot]@users.noreply.github.com"
git commit -am "Update claude-lock.json [skip ci]"
git pull --rebase
git push
```